How a multi-agent run gets started in Claude Code depends on who makes the decision. For one task, the user decides: asking for a workflow in plain language, or including `ultracode` in the prompt, has Claude write a script for that task. For a whole session, Claude decides: setting `/effort ultracode` makes it plan a script for each substantive task. When a suitable script already exists, nothing new needs writing, and a command like the built-in `/deep-research` or a previously saved workflow runs it. These subagent-orchestrating scripts are called dynamic workflows.